**Q: Oops, I ran `claude rm` on a Claude Code background session and then realized I needed that conversation. It's wiped, isn't it?**

The conversation is still there. `claude rm <id>` deletes the background session, but it leaves the transcript, the file that records the conversation, on disk. You can get back to it with `claude --resume`:

```bash
claude --resume
```

Run with no argument, that opens the session picker. If you know the session ID, `claude --resume <session-id>` resumes it directly.

The transcript isn't permanent, though. Like other Claude Code transcripts, it ages out under the retention sweep rules, and retention is 30 days by default. Running `claude purge` would delete a project's transcripts and related state sooner than that.